**Ending the code inside a pod that is slow to exit**

A data-pipeline vendor uses self-hosted Claude Managed Agents on Kubernetes. An engineer has traced a compromised session to a sandbox pod that shows `Terminating`, where code can run for up to 6 minutes on a `Ready` node. He doesn't want to wait.

He ends the processes directly, once for each pod of his session, substituting the pod's name:

```bash
kubectl -n cma exec cma-sandbox-x7k2p -c worker -- \
  /bin/sh -c 'kill -KILL -1'
```

Aimed at another session's pod, this ends that session's work. Next he lists the pods again:

```bash
kubectl -n cma get pods -l anthropic.com/role=sandbox -o wide
```

He checks that the pod no longer shows `Terminating`. A new pod can have the same name, so the status is the thing to read. He then force-stops the work item (the session's entry in the environment's queue) and revokes and replaces credentials.